Section 10.14, Abbreviations, is one part of the protocol that Step 4 of the clinical trial protocol skill instructs Claude to write. The skill lives in Anthropic's `anthropics/life-sciences` GitHub repository, and Step 4 is defined in `04-protocol-operations.md`. The instruction asks for a comprehensive list of all abbreviations used in the protocol, sorted alphabetically, roughly 30 lines long, with each entry in the format "Abbreviation | Full Term". The file supplies example entries such as AE for Adverse Event, but it tells Claude to generate a complete list specific to the protocol being drafted.